A team is porting its inventory-forecasting agent from Python to Java and needs to know when the running agent looks for a replacement token on disk.

The agent uses a customer's OAuth access token from Linked billing, in the Claude Platform OAuth beta, stored in a sandbox credentials file with an `expires_at` field. The Anthropic SDK reads that file again as the token nears expiry. The window is the last 2 minutes before `expires_at`, and in the Java SDK it is the last 30 seconds. So the Python version starts rereading at the 2-minute mark, and the Java port at the 30-second mark.

A `401` is a separate trigger: the earlier token gets one within a few minutes of a refresh, and the client can then reread the file. Any token written there should have more than 30 seconds left.